PR Steward, Claude Code's feature for GitHub pull requests, doesn't start on a pull request that another Claude session in your Claude organization is already watching. A cloud session with auto-fix turned on is one example of such a session. To hand the pull request to PR Steward, turn off auto-fix in that session and then comment `@claude steward` again.